Corporate finance at Anthropic sits at the center of the finance organization, according to Alice Fong, who joined the corporate finance and strategy team in March 2025. The other finance teams partner directly with the business, as go-to-market finance does with sales, and what they learn flows back to corporate finance. From there the team prepares the narrative that the CFO and board need: how revenue performed, what is happening to margins, how cash is being deployed, and what all of it means for the rest of the year.